**Design note: planning a Claude Tag rollout across an organization**

*Scope.* This note outlines what to plan for when Claude Tag, the product that puts Claude in a team's Slack workspace, is to be used across an organization and not only by a few individuals.

*Three stages of practice.* Working with Claude Tag at this scale involves three things, and the plan treats each as its own piece of work:

1. Setting up where Claude Tag has context.
2. Writing a task that goes well.
3. Moving from one-off requests to work that Claude Tag runs on its own.

*Capabilities to decide on.* Three capabilities call for a decision from whoever is leading the rollout.

| Capability | Decision to record |
|---|---|
| Connections can be added to Claude Tag | Which connections to add |
| A spend limit can be set | What the limit should be |
| Scheduled jobs and channel watching are supported | Which recurring jobs and which channels are candidates |

*Suggested order.* Our proposal is to settle connections and the spend limit early, let people practice writing individual tasks, and only then look at scheduled jobs and channel watching. This order is a planning choice of ours. It mirrors the progression in stage three, where a team begins with single requests and later moves toward work that Claude Tag carries out by itself.

*Reading for the rollout lead.* Claude Academy's 10-minute tutorial "Best practices for using Claude Tag" addresses all three stages listed above.